In a repository that mixes several languages, three different functions share the same name. A developer there worries that Claude Code will change the wrong one, whereas her editor always jumps to the right definition.

Her editor's accuracy typically comes from a language server protocol (LSP) server. Anthropic notes that most large-codebase IDEs already have an LSP running, powering "go to definition" and "find all references." An LSP integration surfaces that to Claude Code and gives it symbol-level precision. Claude can then follow a function call to its definition, trace references across files, and distinguish between identically named functions in different languages. Without it, Anthropic warns, Claude pattern-matches on text and can land on the wrong symbol. For multi-language codebases, Anthropic calls LSP integration one of the highest-value investments.